**What a contributor owes after submitting: support, warranties and notice in the claude-code-playground CLA**

The GitHub repository anthropics/claude-code-playground, a collection of Claude Code setups, skills and demos maintained by the Anthropic DevRel team, includes an Individual Contributor License Agreement (CLA), version 2.2. The agreement is between a contributor and Anthropic, PBC, which it calls "the Company". A "Contribution" is an original work of authorship, including modifications or additions to existing work, that is intentionally submitted to the Company for inclusion in, or documentation of, its products.

Section 6, Support and Warranties, keeps the contributor's ongoing burden small. Nobody is expected to support a Contribution beyond what they want to offer. A contributor may give support for free, charge a fee for it, or give none.

The same section disclaims warranties. Contributions are provided on an "AS IS" basis, without warranties or conditions of any kind, whether express or implied. Four are named as examples, and the list is given "without limitation": title, non-infringement, merchantability, and fitness for a particular purpose. The disclaimer has two exceptions. It does not apply where applicable law requires otherwise or where something else has been agreed to in writing.

Section 8, Notification, sets a duty that does continue. Elsewhere in the CLA the contributor makes representations, such as being legally entitled to grant the license (section 4) and each Contribution being their original creation (section 5). By accepting section 8, the contributor agrees to tell Anthropic, PBC about any facts or circumstances they become aware of that would make those representations inaccurate in any respect.

Support is therefore optional under the agreement, while reporting a known inaccuracy in one's representations is an agreed obligation.